**Letting Claude open project files and answering the call**

To investigate why `app.py` fails at startup, Claude needs to request files by path, so Anthropic's beta Python quiet-agent example gives it a tool whose `input_schema` has one required string, `path`. Each `tool_use` block is answered as follows, with `FILES` mapping file names to contents:

```python
path = str(block.input.get("path"))
results.append(
    {
        "type": "tool_result",
        "tool_use_id": block.id,
        "content": FILES.get(path, f"File not found: {path}"),
        "is_error": path not in FILES,
    }
)
```

An unknown path sets `is_error` to true. The tool, which also has a `description`, is named `read_file`.